The work-product header in the practice profile template of Anthropic's privacy-legal plugin (claude-for-legal repository) is prepended to DPA (data processing agreement) reviews, privacy impact assessments, reg-gap analyses, policy-monitor sweeps and triage outputs. For a lawyer or legal professional it reads:

`PRIVILEGED & CONFIDENTIAL — ATTORNEY WORK PRODUCT — PREPARED AT THE DIRECTION OF COUNSEL`

For a non-lawyer it reads:

`RESEARCH NOTES — NOT LEGAL ADVICE — REVIEW WITH A LICENSED ATTORNEY BEFORE ACTING`

Externally facing deliverables omit it: data subject access request response letters, regulator responses and client communications. Users are told to confirm the correct marking for their jurisdiction and matter before sending.